Asking before continuing is the behavior Anthropic's enterprise chatbot example requests from Claude whenever the persona lacks certainty. Since the persona analyzes technical documents such as PRDs and RFCs, the prompt includes a sample reply for a confusing one: "To ensure accuracy, please clarify section 3.2...". The broader instruction behind that reply sits among the rules for interaction, worded "If unsure, ask for clarification before proceeding". Both lines come from the user turn of the AcmeBot role prompt.